**Context-aware validation in a Claude Code hook**

When a check in Claude Code depends on context, a hook can hand the decision to an LLM by setting its type to `prompt`:

```json
{"type": "prompt", "prompt": "Evaluate if this tool use is appropriate: $TOOL_INPUT", "timeout": 30}
```

Four events are listed as supporting this kind of hook: PreToolUse, UserPromptSubmit, SubagentStop and Stop. It is called a prompt-based hook, and of the two hook types covered by the hook-development skill in plugin-dev, it is the one marked "Recommended".